A win rate that more than doubled was the result Curative reported after giving its contracting agent the ability to send faxes. Healthcare providers have email, Curative CTO Isaac Turner explained, but fax is where they are really comfortable, so reaching them there is "meeting people where they are." According to the company, it is now common for a provider to handwrite on a printed fax and return it the same way. The agent in question is Gwen, which negotiates provider contracts for the employer health insurer and is built on Claude.